**Shift handover: open items on our Claude API trace export**

We send OpenTelemetry spans from the Claude API to our observability platform through destinations. Each destination holds an OTLP endpoint, its credentials, and the workspaces that it covers. Four items came up during my shift.

**Closed: staging workspace had no API spans.** The first check found the cause, since no enabled destination covered that workspace. I added it. The spans weren't there immediately, which is expected: after coverage begins, they can take up to a minute to arrive. If they vanish again, also inspect what the client sends. A request whose `traceparent` header has the sampled flag off produces no API span at all.

**Closed: CLI call to delete the old destination failed.** My shell had `ANTHROPIC_API_KEY` exported. When that variable is set, the CLI and the SDK send the key in place of your sign-in or token. On the Claude API, leave it unset for any request that adds, changes, or deletes a destination.

**Open: spans arrive without prompts or responses.** The production destination is set to **Full content**, yet the text is missing. One possible explanation is a HIPAA or FERPA data-handling restriction that an organization has with Anthropic. I don't know whether ours has one, so I've asked our Console admins before touching the setting.

**Watch: the backup destination.** Its **Delivery** column in the Console showed **Failing** twice, meaning a delivery failed. Hover over **Failing** for the last error. If the state changes to **Disabled**, hover over that word to see why, and remember that the API drops spans for a disabled destination.